**Q: Which message do I use for a company-wide Claude Code rollout, and what does it cover?**

Use the standard announcement in Part 1 of Anthropic's Claude Code communications kit, which comes in email and Slack/Teams formats. It does four jobs:

1. It explains what Claude Code is: an AI coding agent that reads your codebase and does real tasks.
2. It gets readers running in two minutes, through Claude Desktop's Code tab or a terminal install.
3. It hands them one concrete task to try.
4. It answers "where does my code go?" before anyone has to ask.

The announcement is draft copy. Rewrite it in your organization's voice, use a real task from your codebase and replace the bracketed placeholders before sending.